**Pointing at a pixel position with Claude's browser tools**

A position seen in a full-viewport screenshot uses the same frame as coordinates in the Claude Messages API's browser toolset, since both are in viewport pixels. The horizontal distance from the viewport's left edge goes in `x`, and the vertical distance from its top edge goes in `y`. Neither may be below 0, so the top-left corner is the smallest point:

```json
{ "type": "coordinate", "x": 0, "y": 0 }
```

This object, marked by `type: "coordinate"`, is a `BrowserCoordinateTarget`.